**If I want a Claude Managed Agent to run every night, I assume I have to host my own cron job that kicks off sessions. Correct?**

No, you don't have to. Claude Managed Agents has a feature called scheduled deployments, announced in public beta on the Claude Platform, that handles this for you. A scheduled deployment runs a Claude Managed Agent on a cron schedule. Every time that schedule fires, the agent starts a new session and completes its task. There is no scheduler for you to build or host. Each firing begins its own new session, so a nightly schedule produces a fresh session each night.